**I inherited a GKE Standard cluster and have no idea how its DNS is set up. How do I find what `cma-sandboxes` needs?**

For this Claude Managed Agents (beta) Helm chart, start in the Google Cloud console: the **DNS provider** field on a Standard cluster's page names the provider. If it's kube-dns, look for the NodeLocal DNSCache:

```bash
kubectl -n kube-system get pods
```

Pods named `node-local-dns` in that list mean the cache is running. In that case the chart's `gke` setting needs a `kubeDnsUpstreamIP` value, and this command prints the address:

```bash
kubectl -n kube-system get svc kube-dns-upstream -o jsonpath='{.spec.clusterIP}'
```

Put the result in `gke: {dns: nodeLocalCache, kubeDnsUpstreamIP: <address>}`.